The standard, non-streaming request is the typical way a chat application talks to the Claude API. The application's server relays the user's message to Claude, then holds until the whole response is complete. Only at that point does it send anything back to the client, meaning the app the user sees. During the wait, the user has no feedback that anything is happening, which makes for an awkward delay.